Excluding Anthropic's IP ranges from a Microsoft Entra Conditional Access policy lifts that policy for every request from Anthropic's addresses, which covers all activity of Claude's Microsoft 365 connector for all members. With a sign-in frequency policy, the connector's background requests are no longer subject to it, and a connection stays signed in until it expires after 90 days of inactivity. Admins who prefer periodic reconnects should leave the policy unchanged. Cloning the policy in report-only mode lets an admin check the effect before making the change.